**Troubleshooting three surprises with Claude Opus 4.8**

**"Which ID do I use after moving from the Claude API to Amazon Bedrock?"**
The string `claude-opus-4-8` is correct for the Claude API, but the two Bedrock options have IDs of their own. Amazon Bedrock lists the model as `anthropic.claude-opus-4-8`. Amazon Bedrock (bedrock-runtime) lists it as `global.anthropic.claude-opus-4-8`. Claude Platform on AWS is a separate platform and keeps the plain `claude-opus-4-8`, as do Microsoft Foundry and Claude Models on Google Cloud, whether Google managed or Anthropic managed.

**"I need a response longer than 128K tokens."**
On the synchronous Messages API, 128K tokens is the output ceiling for Claude Opus 4.8. A higher limit exists in beta on the Message Batches API: sending the `output-300k-2026-03-24` beta header permits up to 300k output tokens. The header covers Claude Opus 4.8, Claude Opus 4.7, Claude Opus 4.6, Claude Opus 5, Claude Opus 5.5, Claude Sonnet 4.6, Claude Sonnet 5, Claude Sonnet 5.5 and Claude Haiku 5.5.

**"My 700,000-word corpus should fit in a 1M-token window, but the estimate is off."**
The rule of about 750k words per 1M tokens applies to models that predate the current tokenizer, the component that converts text into tokens. That tokenizer arrived with Claude Opus 4.7. Under it, 1M tokens corresponds to roughly 555k words or 2.5M Unicode characters. Plan for the 1M-token context window of Claude Opus 4.8 with the 555k figure, by which a 700,000-word corpus is too large for one request.